Every Sunday night, a youth soccer league wants standings and a recap written with nobody pressing a button. The developer already keeps the agent and its sandbox as files and would like the timing stored the same way.

Claude Managed Agents runs scheduled work through a deployment, which is created during setup. It is written as `deployments/<name>.md`, refers to the agent and environment files by path, and joins the same command:

```sh
ant apply agents/recap.md environments/league.yaml deployments/sunday-recap.md
```

A reused environment is named by its `env_...` ID instead. The frontmatter holds `schedule`, `async_tools` and the rest of the create body.

The kickoff, which starts each run, goes in exactly one place. A Markdown body such as "Write this week's recap" becomes a `user.message`. For an Outcome kickoff, `initial_events` goes in the frontmatter and the body stays empty. The file never uses both.